The element templates of the claim-chart skill, part of the Litigation Counsel plugin in Anthropic's claude-for-legal repository, come with a four-step procedure for Claude. First, it picks the template that matches the pleaded count. Second, it asks the user: "Does your jurisdiction's pattern instruction add, drop, or reword any of these?" Third, if the answer is yes, it edits the list before mapping. Fourth, it records three things on the chart's `_elements` sheet: the template used, the pattern instruction or statute consulted, and any jurisdiction-specific modifications.